**Our team runs Claude through Microsoft Foundry, and a sister team uses Google Cloud. Someone told me citable `search_result` blocks are a beta. True?**

That's not the case. Search results, the feature that lets Claude cite content you pass in `search_result` blocks, has stable status, and both teams are covered. It is stable on all of these platforms:

- Claude API
- Amazon Bedrock
- Amazon Bedrock (bedrock-runtime)
- Claude Platform on AWS
- Claude Models on Google Cloud (Anthropic managed)
- Claude Models on Google Cloud (Google managed)
- Microsoft Foundry

On data handling, the feature is eligible for zero data retention (ZDR), with the exception that restrictions apply to Covered Models.